`client.Beta.Sessions.Events.StreamEvents` opens the event stream of a Managed Agents (beta) session in the Go SDK. The method is spelled `StreamEvents`, and `Stream` is the wrong name. It sits next to `List` and `Send` in the `Sessions.Events` group. Session threads use the identical method name for their own events, under `Sessions.Threads.Events`.

```go
client.Beta.Sessions.Events.StreamEvents
client.Beta.Sessions.Threads.Events.StreamEvents
```